Refresh tokens are an optional part of Sign in with Claude (beta). With one, your app can perform a refresh, which yields a new ID token while the user is not sent back to Claude. Each refresh token belongs to a sign-in connection, and both you as the developer and the user are able to end that connection. An app obtains the token by having **Offline access** turned on and requesting the `offline_access` scope.